**`GET /healthz` on the MCP Inspector**

`GET /healthz` is the health endpoint of the MCP Inspector, the tool for testing Model Context Protocol servers. It is served on the web port, which is `6274` in the Docker image's default setup. An external orchestrator, such as a Kubernetes probe or a Compose `healthcheck`, can call it without supplying a token. The response carries nothing beyond this body:

```json
{"status":"ok"}
```